AbbVie said on Anthropic's Claude for Life Science Teams page that Claude plays an important role in how it operates. By AbbVie's account, Claude powers its Intelligent Medical Insights to better serve healthcare professionals, and it anchors the agentic AI ecosystem behind a rapidly growing set of use cases. The company added that, with Claude Enterprise, it is exploring ways to scale that foundation across all of AbbVie.